Anyone who needs the authoritative requirements of the Model Context Protocol (MCP) should read the current specification and its changelog rather than a finalized proposal kept as a historical record, because such a record does not reflect later changes. This caution applies to the Process-type proposal on group governance that David Soria Parra and Sarah Novotny wrote, with Soria Parra as its sponsor. Created on 2025-01-15 and now at Final status, that Specification Enhancement Proposal is SEP-2149, "MCP Group Governance and Charter Template".